A Claude Managed Agents session that spends up to its cap pauses without ending for good. Sending it more events will not get it moving again; work resumes when the session's `budget` is removed or changed, which usually means setting it higher. Clients therefore have two options: update the budget to carry on, or leave the stream loop and consider the session finished. The pause shows up as a `session.status_idle` event whose `stop_reason.type` is `budget_reached`.